Background compaction is the pattern in which a second request writes a summary while the session continues, and the summary is then swapped in. On Claude API models with preserved thinking, Claude Sonnet 5.5 among them, it is a Tier 3 recurring break: it invalidates `thinking` blocks on every conversation that reaches it. Tail-kept compaction shares that tier. Both become append-only only under the `compact-2026-09-04` beta (on-demand compaction). Without the beta, the recommended shape is simple compaction, done synchronously.